**Q: Shortest possible `tools` value that lets a Claude Managed Agents agent write code and look things up online?**

One entry is enough. In Claude Managed Agents (beta, header `managed-agents-2026-04-01`), an agent is a reusable, versioned configuration, and its `tools` list can hold the pre-built toolset:

```python
tools=[
    {"type": "agent_toolset_20260401"},
]
```

That fragment is the `tools` argument of the Python SDK's `client.beta.agents.create` call. With it, the agent can write code, read files, search the web, and more. Check the permissions before you run anything: the toolset's default permission policy is `always_allow`, and that policy stays in force unless you configure one of your own. Some agent setup works differently on Amazon Bedrock.